**Q: Which event tells me a custom role lost a permission?**

That's `rbac_role_permission_removed`. The Claude Compliance API returns it from `GET /v1/compliance/activities`, and it records the removal of a permission from an RBAC (role-based access control) custom role. Request just those activities with the type filter:

```
GET /v1/compliance/activities?activity_types[]=rbac_role_permission_removed
```

One caution applies when you read the results. A request generates one activity for each permission it asks to remove, including permissions the role already lacked, so that a retry still leaves a complete audit record. Seeing the activity therefore doesn't guarantee that the role held the permission just before the request. The counterpart for additions is `rbac_role_permission_added`.